Two failures can originate in the layer between an application and Claude Opus 5.6: the model ID is refused, or the request arrives with settings the model rejects. Either might happen when a framework or gateway adapts requests by model ID and its release doesn't know the new one. Before switching, verify that the installed release recognizes `claude-opus-5-6`.